**How an internal plugin catalog is classified**

A plugin marketplace published by your company, or by a colleague, counts as third-party in Claude Code, just like any marketplace whose name isn't on the official or community lists. Those two sets of names are accepted by Claude Code for marketplaces whose source is a repository under `github.com/anthropics/`. The classification goes by name and has three tiers in total: official, community, and third-party.